**Q: Claude for Manufacturing: how do I start? And can it run from a local checkout?**

Install Claude for Manufacturing from the Claude plugin directory, then say "set us up". That phrase starts the plugin's `onboarding` skill, which asks about your plant's systems and learns your exports, shift pattern and vocabulary. From then on, you describe what you need.

A local checkout works too. Launch Claude with the plugin directory flag:

```
claude --plugin-dir .
```

Once it is running, say "set us up", just as you would after installing from the directory.